`safety_event` is a Claude Code OpenTelemetry event that applies only to a session on v2.1.307 through v2.1.311 that still sends it. It shows which check refused a tool call or required a permission prompt for it. The `category` attribute names the check, with values such as `"managed_policy"`, `"permission_rule"`, `"hook"`, or `"auto_mode_block"`, and `decision` is `"reject"` for a call that didn't run. The other key attributes are `reason_code`, `rule_source`, `tool_name`, and `tool_use_id`. Some calls have no safety event.